**`MessageCountTokensParams` and `MessageCreateParams` in the beta namespace (Anthropic 13.1.0, C#)**

`MessageCountTokensParams` and `MessageCreateParams` are request parameter classes in `Anthropic.Models.Beta.Messages`, and as of Anthropic C# package 13.1.0 neither name starts with `Beta`. Their neighbors that model messages and blocks follow the opposite rule. `BetaUserMessageParam`, `BetaMessage` and `BetaToolUseBlock` are prefixed, as is every block param type. A single beta call to the Claude API usually mixes both styles.

```csharp
using Anthropic.Models.Beta.Messages;

var betaParams = new MessageCreateParams   // unprefixed
{
    Model = "claude-opus-5-6",
    MaxTokens = 16000,
    Messages = messages,
};
BetaMessage resp = await client.Beta.Messages.Create(betaParams);   // prefixed
```